`BetaExternalKey` is the object returned by the Claude API's beta Update External Key endpoint. It represents a CMEK external key config belonging to the caller's organization. An example 200 response looks like this:

```json
{
  "id": "ekey_01SDCCSbTxrXDpWc1phhtcfK",
  "attachment": {
    "type": "attached"
  },
  "created_at": "2024-10-30T23:58:27.427722Z",
  "display_name": "prod-us-key",
  "geo": "us",
  "provider_config": {
    "kms_arn": "arn:aws:kms:us-east-1:111122223333:key/abcd1234-5678-90ab-cdef-000011112222",
    "type": "aws",
    "region": "us-east-1",
    "role_arn": "arn:aws:iam::111122223333:role/anthropic-cmek"
  },
  "type": "external_key",
  "updated_at": "2024-10-30T23:58:27.427722Z",
  "user_profile_id": "uprof_01SDCCSbTxrXDpWc1phhtcfK"
}
```

Its top-level fields are `id`, `type`, `attachment`, `display_name`, `geo`, `provider_config`, `created_at`, `updated_at` and `user_profile_id`.